# Reference: where fallback credit is available

Fallback credit lowers the cost of retrying a refused Claude request on another model: the refusal supplies a token, and the retry redeems it. The feature is in beta on the Messages API, and the models that support it depend on the platform.

| Platform | Models in the beta |
| --- | --- |
| Claude API; Claude Models on Google Cloud (Anthropic managed); Claude Models on Google Cloud (Google managed); Microsoft Foundry (hosted on Anthropic) | Claude Fable 5.2, Claude Mythos 5.2, Claude Fable 5.1, Claude Mythos 5.1, Claude Fable 5, Claude Opus 5.6, Claude Opus 5.5, Claude Opus 5, Claude Sonnet 5.6, Claude Sonnet 5.5 |
| Claude Platform on AWS | Claude Fable 5.2, Claude Fable 5.1, Claude Fable 5, Claude Opus 5.6, Claude Opus 5.5, Claude Opus 5, Claude Sonnet 5.6, Claude Sonnet 5.5 |
| Amazon Bedrock | Claude Fable 5.1, Claude Mythos 5.1, Claude Fable 5, Claude Opus 5.5, Claude Opus 5, Claude Sonnet 5.5 |
| Amazon Bedrock (bedrock-runtime) | Claude Fable 5.2, Claude Opus 5.6, Claude Sonnet 5.6 |

The first row holds the full set of ten models. Claude Platform on AWS has eight, because neither Claude Mythos 5.2 nor Claude Mythos 5.1 appears in its list. The two Bedrock rows share no model, and Claude Mythos 5.2 is absent from both.

Token ownership has a platform-specific rule. Amazon Bedrock, its bedrock-runtime variant, and Claude Models on Google Cloud (Google managed) have no workspaces, so on those platforms a credit token is tied to your caller identity.